A request to Claude on Google Cloud's Agent Platform that goes to the `asia-southeast1` regional endpoint has the region code `sg`. One that goes to Google's global endpoint has the code `global`, no matter where Google ends up serving it. These codes select the region for keys and buckets in a user profile's Google-managed data controls, a beta feature of the Claude API. The set of `us`, `eu`, `sg` and `global` is not fixed, since Anthropic may add regions.